Changing a Plugin's installation settings in a Claude Enterprise organization is a separate job from choosing which version members are served. In the Plugins API, the settings are written at `/v1/organizations/plugins/{plugin_id}/installation_settings/{target}`. A request to the shorter path `/v1/organizations/plugins/{plugin_id}` with the POST method is the Update Plugin endpoint, which switches and pins the served version and leaves installation settings unwritten.